A client built for Model Context Protocol (MCP) version 2026-07-28 may connect to a server running an earlier protocol version and receive a `result` object with no type label. The client handles it as a successful request with final content. This follows from the backward compatibility rule: a missing `resultType` MUST be interpreted as `"complete"`. Absence differs from an unrecognized value, which is invalid. The two results below are equivalent to the client:

```json
{ "jsonrpc": "2.0", "id": 2, "result": {} }
```

```json
{ "jsonrpc": "2.0", "id": 2, "result": { "resultType": "complete" } }
```